**How to get from setup to implementation with Harness Loop by Thinh Le**

Harness Loop is a Claude marketplace plugin by Thinh Le that organises an AI coding agent's work into five stages: UI design, technical design, write, review and verify. These steps cover project setup and the path into stage 3, where code is written.

1. **Initialise the project.** From within the project, run the following command. It records the project's facts and guardrails, and it sets the project up for Codex as well.

   ```
   npx @thinhledev/harness init
   ```

2. **Settle the technical design.** Use the architect agent, the owner of stage 2, before implementation. It decides the architecture, exact contracts and failure modes, writes acceptance criteria as checks, and resolves any project facts that remain unknown.

3. **Implement with harness-write.** This is the stage 3 skill, and it is meant for implementing slices, meaning pieces of the work, from a technical design that is already settled. It builds against the recorded contracts.

4. **Assign one builder per area.** The builder agent owns stage 3. Each builder implements one slice of the settled design and stays within one area of the codebase. When a change spans several areas, several builders run in parallel, one for each area, and all of them work against the same contracts.

5. **Record what was built.** The harness-write skill also records the as-built contract.

Review (stage 4) and verification (stage 5) follow implementation.